`marketplace_app:write` carries the short description "Edit marketplace app" among Zoom's classic OAuth scopes, which are the named permissions granted to a Zoom app. The Zoom plugin's reference in anthropics/knowledge-work-plugins associates three APIs with it. One creates apps, one deletes an app, and one updates an app by manifest.